# Design note: retrieving Cowork and Claude Code session content

**Context.** Our Claude Enterprise organization already calls the Compliance API's chat, file, and project endpoints. We want the same service to retrieve content from Cowork and Claude Code sessions.

**Options.** The first is the Compliance API session endpoints. The second is OpenTelemetry, which is available for these two products as Cowork's OpenTelemetry logging and Claude Code monitoring.

**Decision.** We use the Compliance API, which is the route Anthropic recommends for retrieving session content. Its coverage of Cowork and Claude Code sessions is stable.

**Credentials.** Nothing has to be provisioned. The session endpoints require a Compliance Access Key with the `read:compliance_user_data` scope, and our existing calls already use that key and scope. We need no additional key, scope, setting, or client update.

**Data model.** We store one record per session, since a session corresponds to a single conversation with Claude. Each record holds the transcript as an ordered sequence. The schema needs room for user prompts, assistant responses, and tool calls and results, because a transcript contains all of them.

**Known limits.** Local session capture, meaning capture of sessions on users' machines, depends on the Compliance API being enabled for the organization, and it applies while users are signed in with their Claude Enterprise account. A developer who authenticates Claude Code with a Claude Console Developer API key produces sessions these endpoints will not return. The same gap applies to Claude Code run through a third-party cloud platform, for example Amazon Bedrock, Claude Models on Google Cloud (Google managed), or Microsoft Foundry.